**I already allowed this site in the old Claude Science desktop app's network settings, so Claude should have it, right? I also just changed the settings in Claude and it still can't connect.**

The old settings don't carry over that way. Network settings from the standalone Claude Science desktop app, which has closed, don't apply in Claude by themselves, so what you allowed there isn't enough.

As for the change you just made in Claude: after adjusting settings so that Claude Science (beta) can reach a site, ask Claude again. If the site is still unreachable, give it a few minutes, then start a new chat and repeat the request there.